**Study notes: the Usage area of Claude for Government Analytics**

*Scope.* The **Usage** divider on the Analytics page marks where the time window takes effect. Whatever lies below it reflects the window you choose, within a range of **24 hours** to **90 days**.

*Figures.* Requests, input tokens and output tokens appear in both seat tier views. Estimated spend is shown only in the self-managed one.

*Tokens versus spend.* The two measures handle prompt caching differently. Input that is stored or reused through prompt caching counts toward estimated spend but not toward input tokens, which is why tokens by themselves understate cost.

*Product attribution.* The **By product** table assigns activity as follows:

- Chat in Claude Desktop: Claude Desktop row
- Cowork in Claude Desktop: the same Claude Desktop row
- Code sessions in Claude Desktop: Claude Code row, because they run on Claude Code
- The standalone Claude Code command-line tool: Claude Code row

Each model used during the window is listed in the **By model** table.

*Saving the tables.* Outside the beta **Breakdown** tab, the **Download** menu writes these figures to CSV. Pick one table's entry for a single file, or **All** for a ZIP of the current view with a CSV per table plus `export_info.csv`, which notes the export time, organization, view, window, date range and time zone.

*What lives elsewhere.* A user's progress toward the 5-hour and 7-day limits is shown by the **Usage** bars on the Users page. Delivering usage records to your own collector comes under Compliance and telemetry.